Running commands, reading files, creating them, changing them, locating them and searching inside them are the generic abilities that Claude Code gives Claude. Any command runs through `bash`. Any file can be opened with `read` or created with `write`, and `edit` modifies existing files. To find files Claude uses `glob`, and to search their contents it uses `grep`. This flexible set makes Claude Code a clear example of the principle that agent tools should be abstract.